**Annotated listing: one cached prompt, one late instruction (Anthropic Python SDK)**

```python
response = client.messages.create(
    model=MODEL_ID,                                                   # (1)
    max_tokens=16000,
    system=[{"type": "text", "text": STABLE_SYSTEM,
             "cache_control": {"type": "ephemeral"}}],                # (2)
    messages=history + [
        {"role": "user", "content": user_message},
        {"role": "system",
         "content": "Terse mode enabled - keep responses under 40 words."},  # (3)
    ],
)
```

**(1)** `MODEL_ID` has to name a Claude model that supports mid-conversation system messages, meaning entries with the role `system` inside `messages`. Some models do not, and they return a 400.

**(2)** The top-level `system` argument has two forms. The short one is a string, such as `system="You are a helpful coding assistant. Always provide examples in Python."`. The longer one, used here, is a list of `{"type": "text", "text": ...}` blocks, and such a block can hold a `cache_control` field. `STABLE_SYSTEM` is the text that stays the same from request to request.

**(3)** The instruction that arrived late is added after the newest user turn. Pasting it into `STABLE_SYSTEM` would have been the wrong move. Claude API prompt caching matches on a prefix, so changing a byte anywhere in that prefix invalidates everything after the change. An entry appended to the tail of `messages` leaves the cached prefix as it was.

The position at (3) also satisfies the ordering rules. A user message stands in front of the system entry, and nothing stands behind it. When the conversation continues and this entry remains in `history`, the item that follows it must be an `assistant` turn, since a system entry is either last in the list or directly ahead of an assistant message.